Losing an admin in a Claude Console organization doesn't always take a deliberate human action. Any automation whose Admin API credential can manage admins, such as an API key used under the exception for API keys, has the power to remove an admin or strip the admin role. The scripts to review for this are those that mirror members and roles from an outside system like an HR system or an identity provider; look at what they do with admins.